**`organization_uuid` must match `--org`**

`organization_uuid` is the field on an Access Transparency event that `axt-verify` compares with the UUID you supply through `--org`. Any event with a different value fails, and the verifier for the transparency log (beta) exits `1`. This affects parent organizations: if `axt-verify events FILE` receives an export spanning several child organizations, each event from an organization other than the named one fails. Split such an export by organization beforehand, then verify every part separately with that organization's own `--org` value.